A wedding photographer named Tobias keeps track of many kinds of information: the couples he works with, his to-do items, shoot dates, fuel and equipment costs, the bills he sends out and the money that comes in. Before he adds anything to Claude, he wants to know whether one connector covers all of these.

The Zoho Solo MCP connector, listed in the Claude marketplace as Zoho Solo, lets AI assistants manage daily business operations through natural language. Its listing names six kinds of data it can work with: contacts, tasks, events, expenses, invoices and payments. Each item on Tobias's list has a counterpart among them. The listing adds "other business data" after those six, so the named kinds are not a complete inventory.